**Q: We run a multi-phase Claude agent with a few big milestones, and its tool calls are costly. Where should the history summarization trigger sit?**

A medium threshold of 50k to 100k tokens matches that profile. For SDK-based compaction in the Anthropic Python SDK, where `tool_runner` swaps the conversation history for a summary after a token threshold is exceeded, the Claude Cookbook of November 24, 2025 suggested this range for multi-phase workflows with fewer, larger natural checkpoints and for workflows with expensive tool calls. It balances retaining context against managing its size.

```python
compaction_control={
    "enabled": True,
    "context_token_threshold": 50000,
}
```

Treat the range as a general guideline and experiment. If the agent runs on Opus 4.6, server-side compaction is recommended instead.